**Q: My change to the Anthropic SDK for Python adds the same support to several methods. I figured the tidy thing is one new test file that exercises all of them. Correct?**

No. The SDK's CLAUDE.md guide addresses this case under the rule "One test per method, not a new file." When a change adds the same support to several methods, you extend one existing test per method. The guide says specifically not to add a new file that re-tests everything.

In practice, go through each method you changed, find an existing test for it, and extend that test to cover the new support.